Project tags is a Claude feature that is now generally available for eligible Claude Enterprise organizations, according to the Claude changelog. With it, users attach codes that their organization already uses to three kinds of items: projects, chats, and sessions. They can then see most of the spend on those items broken out by tag.